**Message classes in v2 of the Claude Ruby SDK**

Version 2 of the Ruby SDK uses Claude API version `2026-10-21` and models a request message as a union, meaning a name that stands for several classes. `Anthropic::MessageParam` covers `Anthropic::UserMessageParam`, `Anthropic::AssistantMessageParam`, and `Anthropic::SystemMessageParam`. On the beta side, `Anthropic::Beta::BetaMessageParam` is a union of three classes of its own. Programs that write messages as plain hashes are unaffected.

There are two ways to construct a message object, and both of these give an `Anthropic::UserMessageParam`:

```ruby
Anthropic::MessageParam.new(role: :user, content: "Hello, Claude")
Anthropic::UserMessageParam.new(content: "Hello, Claude")
```

The first form picks the class from `role:`. It accepts keywords only, so a hash has to be expanded with `MessageParam.new(**hash)`. A missing `role:`, or a value outside the three roles, raises an `ArgumentError`. The second form takes no `role:`.

Inspection behaves differently from before. `message.is_a?(Anthropic::MessageParam)` returns `false`, yet a `when Anthropic::MessageParam` branch and `messages.grep(Anthropic::MessageParam)` match as they did. An object made with `.new` also omits `:role` from its `to_h`, and `message[:role]` gives `nil`. The reader `message.role` remains the way to get the role.

```ruby
# Before
typed = messages.select { _1.is_a?(Anthropic::MessageParam) }
roles = typed.map { _1[:role] }

# After
typed = messages.grep(Anthropic::MessageParam)
roles = typed.map(&:role)
```

The split also narrows two beta methods. `clear_at` and `output_config` are defined on `BetaSystemMessageParam` only. Calling either on a user or assistant message once returned `nil`, and in v2 it raises a `NoMethodError`.